**Q: Our CI job for a Claude Code plugin goes red even though the eval results look good to me. One case scored slightly under perfect. Is `claude plugin eval` really that strict?**

By default, yes. The `--threshold` option sets the score that each case must reach, and its default is 1.0. With that default, `claude plugin eval` exits 1 as soon as any case scores below perfect.

Set a threshold that matches the score you actually require. For example, to accept cases scoring 0.8 or higher:

```bash
claude plugin eval . --threshold 0.8
```

Scores aren't the only reason for exit code 1. If every case is at or above the threshold and the command still exits 1, a line on stderr names the cause.